**Why a proxy can add credentials to Claude API calls but not to GitHub requests**

A proxy has to see a request's contents before it can inject credentials. When a Claude Code or Agent SDK agent talks to GitHub, an npm registry, or an internal API over HTTPS, the connection is often encrypted end-to-end. Sending it through a proxy with `HTTP_PROXY` doesn't change that, since all that passes through is an opaque TLS tunnel. Claude API calls are the case where plaintext is available: they can be directed to a proxy that reads and modifies them before forwarding. The environment variable that does this is `ANTHROPIC_BASE_URL`.